`self_hosted` is the environment type in Claude Managed Agents (beta) that moves tool execution into a container on the developer's own infrastructure, served by an outbound-polling worker:

```ts
config: {type: "self_hosted"}
```

Such a sandbox has no `/mnt/session/outputs/` directory, and the worker does not upload deliverables. To get results, the developer chooses an output directory under the working directory, gives its full path in the agent's system prompt, and collects the files from it directly.